Prompt caching is stable on seven platforms. One is the Claude API itself. Three are on AWS: Amazon Bedrock, Amazon Bedrock (bedrock-runtime) and Claude Platform on AWS. Two are the Anthropic managed and Google managed variants of Claude Models on Google Cloud, and the last is Microsoft Foundry. The feature lets requests resume from a cached prompt prefix to cut processing time and cost.